`permissionDecision: 'allow'`, returned from a `PreToolUse` hook in the Claude Agent SDK, auto-approves the tool call that is about to run. It skips most permission prompts, though not all of them. A callback can return it for a chosen set of tools, such as the read-only Read, Glob and Grep, and return `{}` for the rest, which leaves those calls to normal permission checks. Inside a Python callback:

```python
if input_data["tool_name"] in ["Read", "Glob", "Grep"]:
    return {
        "hookSpecificOutput": {
            "hookEventName": input_data["hook_event_name"],
            "permissionDecision": "allow",
            "permissionDecisionReason": "Read-only tool auto-approved",
        }
    }
return {}
```